The `root-cause-capa` skill in the claude-for-manufacturing plugin has no way to run a computed pattern check on a finding that is only an opinion, so it must be warned in advance. When a nonconformance report (NCR) says something like "surface looks wrong" and cites no measurable requirement, the observation is kept as made and marked. The NCR contract's field for that mark is `is_subjective`.